**Q: Can Claude actually work inside PowerPoint on my Mac, or does it only write slide text for me to paste?**

It can work inside the application. The Claude marketplace lists an extension called PowerPoint (By Anthropic), which lets Claude control Microsoft PowerPoint on macOS. The listing describes three kinds of work that it enables: creating presentations, managing slides and editing content. Its one-line summary reads "Control Microsoft PowerPoint with AppleScript automation." With the extension added, Claude has tools to start or open a deck, add or remove slides, and put titles, text and images on them. The listing describes it as a macOS extension, and you have to give explicit permission through macOS security prompts before it accesses PowerPoint.